`model_binding_mismatch` drops follow any switch from Claude Fable 5.2 or Claude Mythos 5.2 to a model released before them, because none of those earlier models reads the thinking blocks these two produce. Claude Fable 5.1, Claude Opus 5.5 and a refusal-fallback model are all such destinations. The switch is a downgrade: the Claude API omits the blocks from that call and responds with 200, in `"error"` mode and in `"drop_block"` mode of `prefix_mismatch_behavior` alike.